Shared files link the two Compose projects in a no-gap change to a Claude Enterprise MCP tunnel on Docker Compose. The second project starts from the same directory as the first, so an edit in `config/` is visible to both. The first project loads those files when it restarts, faulty edit included. For that reason, a failed check on the new proxy, the new tunnel client or the tool-call test calls for undoing or correcting the edit immediately.